A developer building an internal dashboard for a legal-drafting tool wants a line chart of daily tokens per model. The query covers two weeks and groups by model, yet each model comes back as one entry, leaving nothing to plot over time.

Claude Platform's Usage and Cost Analytics API (beta) returns rows, and time slicing is something you request. On `GET /v1/organizations/analytics/usage` and `GET /v1/organizations/analytics/cost`, the parameter `time_bucket_width` accepts `1m`, `1h` or `1d` and has no default. When it is absent, each combination of `group_by[]` values is one row covering the whole range, which is what the developer received.

For the chart, add `time_bucket_width=1d` and also send `ending_at`, since setting a bucket width requires it. For a summary table of two-week totals per model, the original query without a width was already the right one.